Internal service names resolve correctly inside a translation agency's managed Kubernetes cluster, yet the glossary agent's proxy rejects each one with `IP validation failed: <ip> is not a private address`.

The proxy in MCP tunnels on Claude Platform (research preview) dials only RFC1918 private addresses by default. Some managed Kubernetes distributions allocate the Service CIDR, the range that cluster Services get their addresses from, outside RFC1918. One command shows whether this cluster does:

```bash
kubectl get svc kubernetes -n default -o jsonpath='{.spec.clusterIP}'
```

If the address returned is not within `10.0.0.0/8`, `172.16.0.0/12` or `192.168.0.0/16`, look up the cluster's Service CIDR and add it to `upstream.allowed_ips` in the proxy configuration. That list replaces the RFC1918 default, so it must also contain whichever private ranges the agency's other upstream MCP servers use.